**Catching a bad site list in a deployment pipeline**

A fantasy football advice service deploys its agent from a script. The team wants to know whether a typo in the site list surfaces at deploy time, and how to find the faulty line.

Claude Managed Agents (beta header `managed-agents-2026-04-01`) validates the `web_search` and `web_fetch` settings when an agent is created or updated. It also validates them when a session that supplies `tools` is created or updated. Format and limit violations return a 400 `invalid_request_error`. This entry for the Python SDK would fail:

```python
{"name": "web_fetch", "allowed_domains": ["127.1", "example.com"]}
```

A domain format error names the list and the zero-based position, as in `allowed_domains.0: IP addresses are not supported; provide a plain hostname like "example.com"`. Position `0` is the first item.

The session checks again when it first initializes the tool, and it emits `session.error` if an accepted setting is no longer valid.